While reviewing a colleague's Zoom sign-in flow, Lucía asks what would happen if someone captured the short-lived code that comes back after a user approves access.

The defense is PKCE (Proof Key for Code Exchange). The Zoom Apps security guide in the partner-built Zoom plugin (anthropics/knowledge-work-plugins) says all Zoom Apps OAuth flows should use it, because it prevents authorization code interception attacks. PKCE uses a pair of values: a `code_verifier` and a code challenge derived from it. The verifier is stored in the server-side session and never leaves the server. Only the challenge goes out, either sent to the frontend or included in the OAuth redirect URL:

```javascript
req.session.codeVerifier = verifier;
res.json({ codeChallenge: challenge, state: req.session.state });
```

In her review, Lucía should check that the response carries the challenge and that the verifier appears nowhere in frontend code.